The sample prompt for resuming a cut-off Messages API stream on Claude 4.6 and later models is two sentences long:

```text
Your previous response was interrupted and ended with [previous_response]. Continue from where you left off.
```

It is sent as a user message in a new request. The bracketed `[previous_response]` is replaced with the partial response that the client saved before the error. This wording is an example of the instruction to continue, and it should not be used for streams with structured outputs or strict tools, which are re-sent from scratch.